A computer use agent that starts receiving 400 errors after being pointed at Claude Fable 5.2 may still be sending the older tool version. Outside Amazon Bedrock, which is the single exception, this model rejects `computer_20251124`. Switching the request to `computer_toolset_20260801` is the fix, as that is the computer use toolset to use with `claude-fable-5-2` on the Claude API and the other platforms that refuse the earlier tool.